**HIPAA enforcement on the Claude API isn't uniform**

*Does the Messages API always reject a feature that HIPAA readiness doesn't cover, or only sometimes?*

Only sometimes, and two features show the difference. When a HIPAA-enabled organization sends the beta header for thinking titles, `thinking-display-titles-2026-12-01`, the request returns a 400 error. When it includes the browser use tool (the `browser` toolset), the request is not blocked, although that tool is not covered under HIPAA readiness either.

An accepted request therefore says nothing about coverage. If your organization has HIPAA readiness enabled, don't send protected health information (PHI) through a feature that's ineligible, and check the HIPAA Implementation Guide for what your BAA covers. Both features are eligible for zero data retention (Legacy ZDR and the beta Enterprise Frontier Safeguards ZDR).